# Comparison: What Claude Code Telemetry Truncates

Claude Code's optional OpenTelemetry content flags apply different size limits, which explains why one attribute arrives whole and another arrives cut short.

| Flag | Where the data appears | Limit |
| - | - | - |
| `OTEL_LOG_TOOL_DETAILS=1` | `tool_parameters` on `tool_result` and `tool_decision` events (Bash commands, MCP server and tool names, skill names) | Fields such as `full_command` are untruncated |
| `OTEL_LOG_TOOL_DETAILS=1` | `tool_input` on `tool_result` events (file paths, URLs, search patterns, other arguments) | Values over 512 characters are truncated, and the total is bounded to about 4 K characters |
| `OTEL_LOG_TOOL_CONTENT=1` | `tool.output` span event on the `claude_code.tool` span | Content limit per attribute, 60 KB by default |
| `OTEL_LOG_RAW_API_BODIES=1` | JSON-serialized `body` on `api_request_body` and `api_response_body` log events | Content limit, 60 KB by default |
| `OTEL_LOG_RAW_API_BODIES=file:<dir>` | `.request.json` and `.response.json` files under the directory | Untruncated |

Raw bodies are the Anthropic Messages API requests and responses, and they aren't logged by default. File mode is the choice when complete bodies are needed. Its events carry a `body_ref` path in place of the inline body, and the directory should be shipped with a log collector or sidecar rather than through the telemetry stream.

`OTEL_LOG_RAW_API_BODIES` takes effect from the shell, user settings or managed settings. Claude Code ignores it in project and local settings.

Either mode can expose the full conversation history, including the system prompt, every earlier user and assistant turn, and tool results. Turning the variable on implies consent to all that the other `OTEL_LOG_*` content flags would reveal. An untruncated file still lacks Claude's extended-thinking content, which Claude Code always redacts from the bodies regardless of other settings.